**Filtering `message.tools` for MCP tools (TypeScript)**

`message.tools` on the Claude Agent SDK's init message lists the session's tool names, and filtering it by the `mcp__` prefix yields the Model Context Protocol (MCP) tools. In TypeScript, the init message has type `"system"` and subtype `"init"`. Python reads `message.data.get("tools", [])` from a `SystemMessage` instead. Servers that haven't connected and lack a cached tool list are left out.

```typescript
import { query } from "@anthropic-ai/claude-agent-sdk";

const options = {
  mcpServers: {
    // your servers
  },
};

for await (const message of query({ prompt: "...", options })) {
  if (message.type === "system" && message.subtype === "init") {
    const mcpTools = message.tools.filter((name) => name.startsWith("mcp__"));
    console.log("Available MCP tools:", mcpTools);
  }
}
```